On Claude Team and Enterprise plans, a member can invite fellow members to view a chat but may find that an outside address is off limits. The same happens with a colleague at the company who hasn't yet become a member of the Claude organization, since Claude treats that person as an outsider. A public link isn't a workaround, because neither plan offers one. Inviting such people becomes possible only when an admin has turned on Share chats externally.